The `tool_use_id` of a slow call is used more than once in `messages` under async tools on the Messages API. It first identifies the running result, which has `status: "running"`, and it later identifies the final result that carries the outcome:

```json
{ "type": "tool_result", "tool_use_id": "toolu_01", "content": "Started job 12. The tests are still running.", "status": "running" }
```

```json
{ "type": "tool_result", "tool_use_id": "toolu_01", "content": "227 passed, 1 failed: test_login" }
```

The application has to keep track of its running calls itself, since the API doesn't report them. Claude Opus 4.8 and newer models support this, while older models return a 400 error.